**Three usage fields after a `compaction` request**

`usage.iterations`, `input_tokens` and `output_tokens` behave differently when a Claude Messages API request carries the `compaction` parameter (on-demand compaction, in beta on select models, header `compact-2026-09-04`):

- `usage.iterations` holds the summarization call as its `compaction` entry.
- Top-level `input_tokens` is zero.
- Top-level `output_tokens` is zero.

The zeros appear because Claude wrote a summary and generated no reply. They don't make the call free: it is billed and rate-limited as any other request is. A conversation's consumption is the sum across `usage.iterations`, not the sum of the top-level fields.